Whenever a trip-planning conversation grew too long, a travel startup's developer had his app open a blank chat and ask the customer to restate dates, budget and preferences. Customers hated repeating themselves.

Compaction is the context-management strategy built for long-running conversations like these. It takes a conversation nearing the context window limit (the most tokens the model can hold at once), summarizes its contents, and reinitiates with that summary. The distillation is high-fidelity, so the agent continues with minimal performance degradation and carries forward the goals and decisions already made.

The Claude API offers a first-party version that triggers automatically at a token threshold, so he need not build the orchestration himself. He should expect some loss: exact wording and specific numbers may drop out, and what the summary keeps depends on his compaction prompt. A customer's budget figure is the kind of detail that prompt should ask to retain.